**My team keeps telling me they're stretched too thin, and quarterly planning is coming up. Can anything in Claude's Operations plugin help me put numbers on that?**

Yes, the skill for this is `capacity-plan`. It is part of the Operations plugin in the Claude plugin marketplace, and it plans resource capacity through workload analysis and utilization forecasting. Both of your circumstances match its listed uses: it is meant for heading into quarterly planning, and for times when "the team feels overallocated and you need the numbers." The plugin's example prompt for capacity planning shows the kind of request involved: "Analyze our current team utilization and forecast hiring needs for Q3".